`.data` on the object returned by a `list()` call in the Anthropic Python SDK holds the items of the current page and nothing more. Indexing into it is a pitfall for code that wants the full set. Every `list()` call in the SDK auto-paginates, which means that a `for` loop over the returned object itself walks through all pages. With Claude Message Batches, the difference looks like this:

```python
page = client.messages.batches.list(limit=20)
current_page_only = page.data

for batch in client.messages.batches.list(limit=20):  # all pages
    print(batch.id)
```